**Splitting a knowledge base assistant's prompt by how its parts change**

The prompt of a research assistant built on Claude mixes different kinds of content: tool definitions, standing instructions that rarely change, retrieved documents that get updated, and a conversation that keeps growing. A developer who wants a separate cache segment for each kind has exactly enough markers, since one Messages API request accepts four. One goes to the tools, one to the system instructions, one to the RAG (retrieved document) context and one to the conversation history. These markers are the explicit cache breakpoints of prompt caching, set with `cache_control`.